Four practice areas have an intake template file listed for the `/client-intake` skill: immigration, housing, family and consumer matters. Immigration questions go in `immigration.md`, housing questions in `housing.md`, family questions in `family.md`, and consumer questions in `consumer.md`. The list appears in the intake-templates README of the Claude for Law School Clinics plugin, which is part of Anthropic's claude-for-legal repository on GitHub.